**Porting note: moving refusal detection from the Messages API to Claude Managed Agents**

A team that has streamed replies through the Claude Messages API and now runs the same workload as a Managed Agents session keeps its need for refusal handling. What changes is where the signal appears.

*What carries over.* Safety classifiers inspect a response during streaming and may halt it over a possible policy violation, an outcome called a streaming refusal. The behavior is always on in both APIs and covers all models. Following a Managed Agents session's events is one of the situations that it affects, along with showing text as it arrives, acting on partial output such as a tool call, and continuing a conversation after an early stop.

*What to rewrite.* The old handler looked for `stop_reason` `"refusal"` at the end of the stream and read `stop_details` from the `message_delta` event. In Managed Agents, the refused turn ends and the session goes idle, so the new handler reads the `session.status_idle` event in the session's stream. It marks the turn refused if either `stop_reason.type` or `stop_details.type` equals `"refusal"`. A direct translation that tests only the stop reason misses cases, because a refused turn can carry `stop_reason.type` `"end_turn"`. Testing only `stop_details` fails as well: that field is `null` on every other turn and sometimes on a refused one.

*Where the port can run.*

| API | Status | Platforms |
| --- | --- | --- |
| Messages API | Available | Claude API, Claude Platform on AWS, Amazon Bedrock, Amazon Bedrock (bedrock-runtime), Claude Models on Google Cloud (Anthropic managed and Google managed), Microsoft Foundry |
| Managed Agents | Beta | Claude API, Claude Platform on AWS |